Lena likes to squeeze a terminal into a thin strip at the bottom of her screen. In a new project folder she types `claude rc` there to start Claude Code's Remote Control server mode, and gets a message beginning `Error: Workspace not trusted.` She isn't piping or redirecting anything, so the error puzzles her.

The window is the cause. `claude rc` is the alias of `claude remote-control`, and in an untrusted directory it has two variants of this error tied to the terminal itself. One appears when the terminal is too small to show what trusting the directory turns on. The other appears when the terminal didn't report its size.

Lena can enlarge the window, or switch to a normal terminal window, and then run `claude rc` again.